Packing several dialogues into one block of prompt text raises two questions: where does each dialogue end, and who is speaking? Anthropic's Acme Insurance chatbot, a Python example for the Claude API, answers the first with paired tags that carry a number, such as `<example 1>` and `</example 1>`. It answers the second with two prefixes, `H:` for the customer's line and `A:` for the assistant's response. Five dialogues are formatted this way, and they are all kept in the same constant, `EXAMPLES`.